**Q: New admin here. People keep saying "scope" when they talk about Claude Tag settings. What are the scopes, and where do I see them?**

A scope is a level at which you configure Claude Tag, the version of Claude that works in your team's Slack channels on Team and Enterprise plans. In the Claude Tag admin console, look under Claude's access and open the Channels tab, which lists every scope in a three-level hierarchy. `Slack` sits at the top as the organization-wide root. Each paired Slack workspace appears under that root, and each workspace's channels appear underneath it. Every one of these scopes has a page of its own, so you can open the root, a workspace or a single channel separately.